Two ways exist to handle the code change made in each round of hill-climbing, the loop that reruns a fixed eval after every edit to a Claude-powered app. One is to apply it automatically and let the owner look at the outcome later, which is what happens unless another choice is made. The other is to present the diff first and wait for a yes or no. Whichever the owner picks during plan approval is saved in the loop's `_state.json` file under `approve_each_round`.